**What code belongs with a GPLv3 binary**

To generate a piece of object code, install it, run it if it is executable, and modify the work, a person needs certain source code and the scripts that control those steps. They may also use general-purpose tools or generally available free programs, unmodified, that are not part of the work; those are not counted, and neither are the work's System Libraries. What remains is called the "Corresponding Source" in the GNU General Public License v3.0. Anthropic's anthropics/skills repository prints that license in THIRD_PARTY_NOTICES.md, where it is listed for FFmpeg 7.0.2.